**Recovering when Claude Code won't start because of its version**

A developer whose Claude Code exits at launch for being too new or too old still has tools to fix the install. Being too new means exceeding the `requiredMaximumVersion` ceiling in managed settings, and being too old means falling under the `requiredMinimumVersion` floor (both keys need v2.1.163 or later). In either case three commands continue to run for recovery: `claude update`, `claude install` and `claude doctor`.